**Letting someone other than an Owner manage Claude in Slack**

Most settings that limit where Claude Tag works in a Slack workspace can be changed only by someone holding the Owner role in the Claude organization. An Enterprise organization whose Owner wants a colleague to handle this work has a route for it: the Owner can pass many of these restriction controls to others by way of the **Claude Tag Admin** permission. That delegation option belongs to the Enterprise plan.